The pitch-deck skill of the Pitch Agent plugin, published in Anthropic's anthropics/financial-services GitHub repository, has formatting standards that list four indicators of an undersized visual, all to be avoided on a PowerPoint slide. The chart occupies a small fraction of the available space. Text labels are unreadable. Large empty areas surround the visual. The visual appears as a "thumbnail".